Tavily, according to its listing in the Claude marketplace, is one API that covers three kinds of work: search, extraction, and research. The same listing claims that Tavily is built for the accuracy, speed, and security that production agents require. Both statements are the listing's own description of the product.